**My pipeline sends whole code repositories to `claude-haiku-4-5`, and some of them now run to 300K tokens. Can I stay on a Haiku model?**

You can, but you need a different Haiku. Claude Haiku 4.5 has a 200K-token context window and a maximum output of 64K tokens, so a 300K-token input exceeds its limit, as would any response longer than 64K tokens. Claude Haiku 5.5 (`claude-haiku-5-5`) raises those limits to 1M tokens of context and 128K tokens of output.

The Models API returns the live values. With a Python SDK `client`:

```python
m = client.models.retrieve("claude-haiku-5-5")
m.max_input_tokens   # context window (int)
m.max_tokens         # max output tokens (int)
```

Workloads within 200K of context and 64K of output still fit Claude Haiku 4.5, which remains Active.